Running `claude-opus-5-6` with built-in tools on managed infrastructure takes an agent definition first and a session second. The session refers to the agent through an object carrying `type`, `id` and `version`, and it also takes an `environment_id`. This Python example assumes that `environment` was already created:

```python
agent = client.beta.agents.create(name="Task Runner", model="claude-opus-5-6",
                                  tools=[{"type": "agent_toolset_20260401"}])
session = client.beta.sessions.create(
    agent={"type": "agent", "id": agent.id, "version": agent.version},
    environment_id=environment.id,
)
```

Both methods, `agents.create` and `sessions.create` under `client.beta`, belong to the Claude Managed Agents beta.